An operations director at a design agency reads his lawyer's memo on a vendor contract and asks why the data-protection part is marked incomplete when the main agreement was read from start to finish.

The explanation comes from the vendor-agreement-review skill in Anthropic's commercial-legal plugin. His contract incorporates a DPA, a separate data-terms document, by URL, and nobody has read it yet. According to the skill, the DPA carries the contract's real data terms: subprocessor rights, breach-notification timing, data-return mechanics, standard contractual clauses and audit rights. The note that Claude is told to place in the memo therefore says, "Without reading it, the data-protection analysis below is partial." The gap is closed by routing the DPA to `/privacy-legal:dpa-review`, if installed, or by fetching and reading it inline.